Organization settings > Data and privacy is where teachers export and download their data during a Claude for Teachers account migration. They should do so before the 30-day deadline, and admins should ask them to. A teacher who can't export should contact Support, also before the deadline. An account that takes no action closes at the deadline and is deleted with its data.